**Reviewing a pull request for our Claude Sonnet 5.6 chat backend. What should I look for so returned thinking blocks don't get invalidated?**

Check that the code is append-only. Claude Sonnet 5.6 has preserved thinking, so the Claude API runs a prefix check, which verifies that the content before each returned thinking block is unchanged. Three questions cover the review.

First, does each assistant turn go back exactly as the API returned it, even thinking blocks whose text is empty? Second, are `system` and `tools` built once per conversation, with that same copy sent on every request? Third, does every update go into a new message at the end and then stay where it was put? A "no" to any of these marks code that can invalidate thinking.